Usage and Cost are two Claude Console pages that show what a Claude Console organization, the kind for building with the Claude API, uses and spends. The Usage page is at platform.claude.com/spending/api-usage, and the Cost page is at platform.claude.com/spending/cost. A Claude Enterprise organization has a different view, the Analytics dashboard at claude.ai/analytics, which shows how people use Claude.